A cloud procurement analyst at a retailer knows that her company already does business with a cloud provider. Engineering wants to run agents in-house, and she asks whether the calls to the AI model have to go straight to Anthropic.

They do not. In self-hosted Claude Managed Agents, Anthropic's agent service run in the customer's own cloud or on-premise, model requests go where the customer chooses. There are three kinds of destination:

- Anthropic directly
- a cloud provider: Amazon Bedrock, Google's Agent Platform, or Microsoft Foundry
- the customer's own gateway

If the retailer uses one of those three cloud offerings, it can send the agents' requests to Claude there, while hosting the agents, credentials, and session history itself. Anthropic announced self-hosted Managed Agents in private beta on November 12, 2026.